A count of 30+ products, alongside six named areas (SMS, Voice, WhatsApp, Verify, SendGrid and Compliance), is the coverage that one Claude marketplace listing claims for a set of skills aimed at AI coding agents. Those are Twilio Skills, and the listing is that of the Twilio plugin for Claude Code, which includes them.